Accepting the terms for an organization is how access to Enterprise Frontier Safeguards (EFS, in beta) is obtained on Claude Platform, unless the Anthropic account team granted access earlier, in which case no acceptance step is needed. Both the acceptance and the rest of the EFS setup call for one specific role in the Claude Console: Organization Admin.